**`inline` vs `discovery` for a Kubernetes issuer in Claude WIF: which one, and what is `issuer_url` even for in inline mode?**

Choose by reachability. If your Kubernetes issuer is publicly reachable, register the Workload Identity Federation (WIF) issuer with discovery:

```json
"jwks": {"type": "discovery"}
```

If it isn't, use `inline` and paste the cluster's keys. In `inline` mode, `issuer_url` serves purely as a value to compare: Anthropic checks it against the `iss` claim of the pod's JWT and never attempts to reach it. That is why a cluster-internal address like `https://kubernetes.default.svc.cluster.local` works there. Inline mode also makes you responsible for pushing new keys after the cluster rotates its service account signing key.